**Someone on my team could link their work Outlook and SharePoint to a Claude account that isn't ours. Is there a switch for that?**

There is. Turn on the setting named "Restrict verified-domain connectors to your enterprise." With it on, members of your organization are stopped from connecting a work Microsoft 365 account to a Claude account that sits outside your organization. It matters because the Microsoft 365 connector, Anthropic's hosted integration that lets Claude reach Outlook, SharePoint, OneDrive and Teams, is offered on every Claude plan: Free, Pro, Max, Ultra, Team and Enterprise. This setting is the control aimed at which Claude account a work Microsoft 365 account gets connected to.